**`device-permission-change` (Zoom Video SDK for Web)**

`device-permission-change` is fired by the Zoom Video SDK for Web when a device permission changes. The payload has two fields. `name` identifies the device and is either 'microphone' or 'camera'. `state` gives the permission and is 'granted', 'denied' or 'prompt'. The Zoom plugin's event-handling guide logs both values in one line:

```javascript
client.on('device-permission-change', (payload) => {
  const { name, state } = payload;
  // name: 'microphone' | 'camera'
  // state: 'granted' | 'denied' | 'prompt'
  console.log(`${name} permission: ${state}`);
});
```